**Briefing: the case for Claude Code telemetry in Kashyap Coimbatore Murali's ROI guide**

"A quickstart to measuring the return on your Claude Code investment" is a guide written by Kashyap Coimbatore Murali and kept in the anthropics/claude-code-monitoring-guide repository on GitHub. It covers how to observe Claude Code usage with OpenTelemetry metrics, starting at Prometheus configuration and ending at automated reporting. The stated aim is to let engineering leadership make data-driven decisions about what the organization invests in AI tooling.

*The productivity argument.* Murali opens by citing Anthropic's research on software development impact, which found that 79% of Claude Code conversations were automation tasks. He reads that figure as evidence that teams see productivity gains far beyond simple code completion.

*The measurement gap.* The guide assumes that a team probably already understands why developer productivity tools are needed. What the team lacks, it argues, is telemetry, meaning usage data that Claude Code emits as metrics. Three questions depend on that data:

1. Are developers actually using Claude Code?
2. Which teams are getting the most value from it?
3. What is the real cost per feature or bug fix?

*The tooling requirement.* Claude Code can print its metrics to the terminal through a console exporter, and the guide uses that to confirm telemetry works. Murali treats console output as a debugging aid only. Measuring return on investment (ROI) for real requires Prometheus, the metrics store in the guide's setup, because it supplies dashboards, historical data and executive-ready visualizations.